One job with one context calls for one agent. Three situations justify more: roles that need different tools, credentials or models, work that fans out across many independent items, and an escalation tier. Even then the order is fixed, with the most valuable subagent built first and a coordinator added only once a subagent has worked by itself. That is how Anthropic's launch-your-agent skill decides on a Claude Managed Agents coordinator and roster, configured as `multiagent` and bounded by depth 1, 20 roster agents and 25 threads.